`github_app_link_allowlist_updated` is a Compliance API activity type that concerns the organization's allowlist of GitHub accounts for the Claude GitHub App. It is recorded when the allowlist is turned on, when it is turned off, or when the accounts on it are changed. To list these events, pass the type to the `activity_types[]` filter:

```
GET /v1/compliance/activities?activity_types[]=github_app_link_allowlist_updated
```